Claude Opus 5.6, Claude Opus 5.5, Claude Opus 5, and Claude Opus 4.8 are the four Opus models that support async tools in Claude Managed Agents. The corresponding IDs are `claude-opus-5-6`, `claude-opus-5-5`, `claude-opus-5`, and `claude-opus-4-8`. With async tools, which are in beta, an agent can respond to messages while its tool calls run. Each of the four is available for the feature on the Claude API, Claude Models on Google Cloud (Anthropic managed), and Claude Platform on AWS.